**I use a screen reader, and the colored code in Claude Code's diffs seems to bog it down. Is there a way to get plain text?**

Set `syntaxHighlightingDisabled` to `true`. Claude Code has a built-in highlighter that colors code according to its language wherever it shows diffs, code blocks, and file previews in the terminal. Turning this key on switches the highlighting off in all three, so they appear as plain text.

```json
{
  "syntaxHighlightingDisabled": true
}
```

The key is a Boolean, and its default of `false` leaves highlighting active. It works in any settings file, whether user, project, local, or managed. A slowed screen reader is one reason to use it, and colors that clash with your terminal theme are another.